A junior developer named Tomás wants a private second opinion on a senior colleague's pull request before he says anything in public. Last week he let Claude Code comment on a different PR, and he worries that the choice stuck and a comment will now appear under his name.

It won't. Ultrareview, the research preview cloud code review that Claude Code runs with `/code-review ultra`, never posts findings to a pull request unless the user chooses to on that run. The default is `--no-post`, and posting is decided separately for each run, so last week's choice doesn't carry over.

```text
/code-review ultra 1234
```

If Tomás launches this without choosing to post, the findings stay in his session. Posting is an option on Claude Code v2.1.227 or later for pull requests on `github.com`, and he has to pick it each time he wants it.